Nothing dated after March 17, 2026, was reachable by the research agent, because its search and fetch tools ran over an Anthropic web index with that cutoff. Working without a shell, the agent issued between 12 and 33 searches per task (refused attempts counted) and saw roughly one in four fetches fail. The harness's tools carried no charges, so only model tokens entered the bill, priced at list rates from usage records and averaged across three runs. That average is the cost per task Anthropic reports for Claude models on DeepResearch Bench II.